**Hi all, first multiagent project here. I'd like to know which thread is eating the most context and money, and how often each tool fails. Do I have to compute that from events?**

The Console computes it for you. In the Claude Managed Agents session viewer (Console sidebar, **Managed Agents**, **Sessions**; Developers and Admins only), press `d` to open the Inspector side panel.

The **Threads** tab shows status, context size and cost per thread. It also charts context size for the current thread and lets you switch to another thread.

The **Tools** tab lists every configured tool along with its call count, failures and median duration. From there you can jump to any individual call.